An IT lead supports two organizations, one on a Claude Team plan and one on an Enterprise plan. Staff at both have asked when Claude will be able to check their own calendars and files for requests they make in Slack channels, and he needs an accurate answer for each group.

The feature they mean is Claude Tag (beta) using a person's own connectors, such as a calendar, a drive, or accounts in the CRM, for that person's request in a channel. Anthropic's announcement of September 24, 2026 gave its availability as "Rolling out now on Team plans, with Enterprise to follow." As of that date, then, the rollout was in progress for the Team organization, while Enterprise was described as coming afterward. The lead can also tell both groups that the feature was announced as a beta.